Wholesale quotes at a coffee roastery stack several discounts, and the owner wants to see Claude's reasoning printed apart from the price. With the Python SDK and Claude Haiku 4.5, extended thinking provides this: the request sets a token budget for reasoning, and the response holds separate block types.

```python
client = anthropic.Anthropic()

prompt = "Quote 40 bags at $14 with 10% off, then $25 credit."

response = client.messages.create(
    model="claude-haiku-4-5",
    max_tokens=16000,
    thinking={"type": "enabled", "budget_tokens": 10000},
    messages=[{"role": "user", "content": prompt}],
)

for block in response.content:
    match block.type:
        case "thinking":
            print(f"Thinking: {block.thinking}\n")
        case "text":
            print(f"Answer: {block.text}")
```

The loop reads reasoning from `block.thinking` and the quote from `block.text`. The 10,000-token budget satisfies both rules: at least 1,024 and less than `max_tokens`. Extended thinking is a deprecated legacy feature, and Claude 4.7 and later models reject it with a 400 error.